A dashboard row for one claude.ai Security posture control can show three values: an identifier, a name to display, and an outcome. The Compliance API results endpoint supplies all three for each control it lists. The identifier comes in `id` and the name in `display_name`. The outcome is Passed (`passed`), Failed (`failed`), Not attested (`not_attested`) or Descriptive (`descriptive`), and the field that carries it is named `rating`.